**Where did GitLab say it wanted to take Claude next, and what did it think of Anthropic as a partner?**

At the time of Anthropic's case study, GitLab was eager to integrate Claude further into its products through the Anthropic API and to drive adoption of Claude internally. Taylor McCaslin, product lead for AI and ML tech at GitLab, saw the GitLab–Anthropic partnership as a key driver of that future and said: "Anthropic is a leader on the model development front, particularly at the speed of releasing models. The models are constantly getting better, faster, and cheaper." That assessment is McCaslin's own.